Omar schedules a nightly script that sends `/usage` through the TypeScript Agent SDK. He authenticates it with a token from `claude setup-token`, passed as `CLAUDE_CODE_OAUTH_TOKEN`. The reply contains the report text, but the structured data he wanted to chart is missing.

The token explains it. The structured copy is the `usage_report` field on the assistant message (type `SDKUsageReport`, Agent SDK v0.3.273 or later). Claude Code attaches it only when the session uses a claude.ai credential, that credential shows a known plan type or carries the `user:profile` scope, and the account isn't on usage-based billing. A `claude setup-token` token doesn't qualify by default, because it carries only the `user:inference` scope.

Omar's script should read `usage_report` when it is present and otherwise use the text in `message.content`.